`client.beta.messages.toolRunner()` is the Anthropic TypeScript SDK's entry point to the beta tool runner. Awaiting it runs the tool loop with Claude and yields the final message. To read the text, loop over `finalMessage.content` and select blocks whose `type` is `"text"`. Here `getWeatherTool` is a tool defined with `betaZodTool()`.

```typescript
const finalMessage = await client.beta.messages.toolRunner({
  model: "claude-opus-5-6",
  max_tokens: 1024,
  tools: [getWeatherTool],
  messages: [{ role: "user", content: "What's the weather like in Paris?" }]
});

for (const block of finalMessage.content) {
  if (block.type === "text") {
    console.log(block.text);
  }
}
```